**Why "copy all" breaks on wrapped JSON**

Users who press "copy all" on generated JSON expect to get only JSON. When Claude's reply includes an explanatory header, a markdown code block and a footer, the copy picks up all of that, so people must manually highlight just the JSON. Claude Academy's Vertex AI course illustrates this with a web app that turns a written description into an AWS EventBridge rule, a case where the application needs Claude's structured output in raw form.